**Q: One thread in my Claude Managed Agents workflow run is going off track. Can I target it with `user.interrupt` and its `session_thread_id`?**

No. In Managed Agents (beta), an interrupt that names one of a run's threads stops nothing. The other form doesn't reach the run either: a `user.interrupt` with no `session_thread_id`, or one that names the primary thread (the agent's own thread), stops the agent's current turn and ends no run.

In fact, no event that your client sends ends a workflow run. The way to halt one is through the agent: send a `user.message` asking it to stop its runs.